The `k12-check-for-understanding` skill, which Anthropic publishes for building formative math checks, has a fallback for its slides path. If the slide deck can't be created or written, it tells Claude to write both `.html` files, the check and the teacher guide, as the skill's `references/output.md` file specifies. In that case Claude is also told not to mention slides.